**Quickstart versus Kubernetes: do the connection settings differ?**

*I develop against the self-hosted Claude Managed Agents quickstart stack locally, and we also have a Kubernetes deployment.*

Both use the same two variables, `ANTHROPIC_BASE_URL` and `ANTHROPIC_API_KEY`. For the quickstart stack, the address is `http://127.0.0.1:8400`, and the server API key is the `CMA_SERVER__API_KEY` value in `.env`. Run these commands from the directory that holds that file:

```bash
export ANTHROPIC_BASE_URL=http://127.0.0.1:8400
export ANTHROPIC_API_KEY=$(grep '^CMA_SERVER__API_KEY=' .env | cut -d= -f2)
```

On Kubernetes you set those two variables for that deployment, with one extra duty: keep the port-forward running while you make calls. In either case, avoid running Claude Code or `docker compose` in that terminal, since they read the same variables.